**Q: Two things land on my desk every month: a look at how rivals pitch themselves and a summary of how our marketing did. Does Anthropic's Marketing plugin have anything for either?**

There is a slash command for each. For the look at rivals, `/competitive-brief` researches competitors and generates a positioning and messaging comparison. For the summary of results, `/performance-report` builds a marketing performance report with key metrics, trends and optimization recommendations. Both are among the seven commands of the Marketing plugin in Anthropic's GitHub repository anthropics/knowledge-work-plugins.